"Loop in GC," "call outside counsel" and "route to supervising attorney" are three ways Anthropic's employment-legal plugin can phrase an escalation, meant for in-house, solo or small-firm, and clinic users respectively (GC is general counsel). Every skill takes its wording from the practice setting chosen during setup, where the choices are solo/small firm with no hierarchy, midsize/large firm, in-house, government/legal aid/clinic, or none of these. That question is part of the cold-start-interview skill in the claude-for-legal repository.